# Troubleshooting output from Claude for Financial Services Skills

These entries cover Claude for Financial Services Skills, the six research preview Skills for valuation modeling, competitive analysis, research reports and due diligence. Access is exclusive to Claude for Financial Services users who sign up on the waitlist.

**The analysis covers a period or metric you didn't want.**
Check what the prompt told Claude. Providing context is a best practice with these Skills: mention the industry, the time period and the specific metrics to focus on. With the Earnings Analysis Skill, which writes earnings update reports for companies already under coverage, that could mean naming the quarter and the metrics you care about.

**The first draft has a peer or an assumption you disagree with.**
This is normal, because the Skill produces the draft and the judgment stays yours. After Claude generates output with a Skill, you can request adjustments, such as a different peer in a comparables (comps) table.

**The draft is sound but incomplete.**
Refinement isn't limited to corrections. You can also ask Claude for additional analysis on top of what it delivered.

**You aren't sure the output is ready to share.**
Before it leaves your desk, trace the important numbers back to where they came from. For a comps spreadsheet, follow two or three multiples back to the underlying fundamentals and compare the peer selection rationale with the set you would have chosen. This check belongs to any such deliverable, including work done outside these six Skills.

**A number doesn't tie out to its source.**
Point out the figure and ask Claude to revise.